Authenticating against a `download_url` and dealing with its redirects is a frequent forum topic for people fetching Zoom recordings. So are bulk downloads that span an account or its users, and questions about obtaining transcripts and whether transcription is available. The partner-built Zoom plugin for Claude records all three as common Zoom REST API asks in its rest-api skill, under the heading "Recordings + Transcripts".